A quiet month on the Claude API costs less than a busy one, because Anthropic charges for what was actually used each month. The currency is always USD, and customers have credit card and invoicing options for paying. A developer who wants to follow consumption while the month is under way can find usage tracking in the Claude Console.